**Returning to multi-day work in Claude Code**

When a task stretches over several days, you need a way back into the right session. If it was the last one you used, a single shell command reopens it: `claude --continue`. To return to one particular session, name it while you're still inside it and use the name from the shell afterward. For example, typing `/rename oauth-migration` in the session lets `claude --resume oauth-migration` bring it back later.